A smart-building controller exposes several hundred actions: lights, locks, elevators, sprinklers and more. The developer wrote a keyword matcher that guesses which handful of tool definitions to send Claude for each request, and it keeps guessing wrong on phrases like "get the lobby ready for guests."

The tool search tool on the Claude API hands that selection to Claude. It enables Claude to dynamically discover and load tools on demand from large tool catalogs, so the app does not need to pick the subset in advance.

Anthropic launched the tool search tool in beta on November 24, 2025. On February 17, 2026 it stopped requiring a beta header, the request header that opts into a beta feature. The developer can replace the keyword matcher with the tool search tool and send no beta header for it.